It is Thursday afternoon, and an account coordinator at an advertising agency is still waiting on two of six reviewers to sign off on a campaign video. He would like to nudge the two without bothering the four who already answered. The Adobe Workfront plugin in the Claude marketplace includes two reminder tools for approvals:

```
approvals_send_reminder_to_participants
approvals_send_reminder_to_undecided
```

The names differ in who receives the reminder. `approvals_send_reminder_to_participants` is addressed to an approval's participants, and `approvals_send_reminder_to_undecided` is addressed to the undecided. Since the coordinator cares only about people who have not yet made a decision, the second name is the one that matches his case. These two are the only tools with "reminder" in their names among those that the plugin lists.